**Side-by-side comparisons of Claude models**

A side-by-side comparison is one way Anthropic suggests choosing a replacement when a Claude model is deprecated. The user tests different models and compares how each handles the same kind of material. Anthropic recommends building these tests around the kinds of prompts and conversations that matter the most to the user, so that the comparison points to the best alternative model for that person before the old one is retired.